Files API support on a self-hosted Claude Managed Agents server needs a server setting, and uploads aren't possible before you make it. Three limits remain afterward. Clients can't download the files that were uploaded. Workers that you start yourself don't get files. On Kubernetes, sandboxes get files only once you have also turned on copying, which is a separate step from setting up the Files API.